Canopy's JQL-like filter syntax, the advanced search language specified in the build plan in Anthropic's archived repository anthropics/riv2025-long-horizon-coding-agent-demo, lets individual conditions be joined into larger queries. It provides the operators `AND`, `OR` and `NOT`, parentheses for grouping, and `ORDER BY field ASC/DESC` for sorting. An illustrative query assembled from the plan's field examples:

```
sprint = ACTIVE AND (type = Bug OR priority = High) ORDER BY storyPoints DESC
```